**Token usage when running in parallel in Claude Code**

Token usage in Claude Code multiplies when several sessions or subagents run at once. Subagents are delegated workers that each have their own context, and the workers in every parallel approach are Claude sessions. The warning is therefore relevant whichever approach you pick: subagents, agent view, agent teams, dynamic workflows, or projects.